**Q: My plan: start a chat on a strong Claude model, then hand the same conversation to a cheaper one once the hard part is over. Any catch?**

Two catches. A mid-conversation switch cold-starts the prompt cache, so the new model begins without the cached prefix you had built up. And where the new model cannot read the old model's thinking blocks (the reasoning produced in earlier turns), it carries on without that reasoning.

The guidance for the Claude API is to switch models between conversations, not inside one. This reaches beyond manual handoffs: any design that routes a single conversation between models inherits the same costs, so count them when you estimate the saving.